**`PUT` and `DELETE` on `/tasks/{task_gid}` in Asana**

`PUT /tasks/{task_gid}` updates an Asana task and replaces only the fields that the request sends. The same call completes a task when the body sets `completed` to true:

```
PUT /tasks/{task_gid}
{"data":{"completed":true}}
```

`DELETE /tasks/{task_gid}` deletes the task, which in Asana's REST API means moving it to the trash. Both behaviors are stated in the reference of the asana-api skill, part of the asana plugin in anthropics/claude-tag-plugins.